**Which URL do message threads live at, and will I need a second response parser?**

Neither a new URL nor a new parser is needed. Message threads on the Claude API are in beta and use the regular `POST /v1/messages` endpoint. Two things are added to the request. One is a body field named `thread`, which on the first turn looks like this:

```json
"thread": {"type": "create"}
```

The other is the beta header, which belongs on every request of the thread, including all the follow-ups:

```
anthropic-beta: message-threads-2026-08-12
```

What comes back is the usual message object, so the code that reads responses today keeps working.